A streaming refusal on Claude Platform is the way a stream ends when a safety classifier stops it. Safety classifiers check a response while it streams, and they can halt it for a possible policy violation. Because the check runs during streaming, the stop sometimes comes after an app has already displayed part of the text. The app's stream handler is responsible for detecting the refusal and discarding that partial text.